A museum's audio-guide service, written in Go, lets Claude pull lengthy exhibit notes through a tool. Visitors' questions trigger further API calls, and the developer wants those notes cached but is unsure what the tool function should return.

With the beta tool runner in the Claude Go SDK, which executes tools and passes results to Claude automatically, prompt caching is requested in the handler's return value. The runner does not currently let you set `cache_control` on the outer `tool_result` block, so the setting goes on the inner text block:

```go
return anthropic.BetaToolResultBlockParamContentUnion{
	OfText: &anthropic.BetaTextBlockParam{
		Text:         notes,
		CacheControl: anthropic.NewBetaCacheControlEphemeralParam(),
	},
}, nil
```

Here `notes` is the string of exhibit text. `OfText` holds a pointer to the text block, and the trailing `nil` is the handler's error value.